**What `scan_invalid_archive` says about a plugin version**

With `status` `errored` and `reason` `scan_invalid_archive`, the Plugins API is reporting that the content scan refused the version's archive or could not process it. What the files say was never checked. Another run of the scan does not help. Fix the archive by changing the files, then store a new version. One cause is a pair of paths that differ only in letter case, such as `Read.md` and `read.md`.